**How to connect a C# MCP server to Claude for Desktop on macOS or Linux**

These steps register the C# weather server from the Model Context Protocol (MCP) "Build an MCP server" tutorial with Claude for Desktop, the host application that launches the server.

1. **Get the current app.** Download Claude for Desktop from https://claude.ai/download. If it is already on your machine, update it to the latest version before testing.

2. **Open the configuration file.** Claude for Desktop reads its MCP settings from `claude_desktop_config.json`, which you edit in any text editor. Create the file yourself if it isn't there yet. On macOS it lives at `~/Library/Application Support/Claude/claude_desktop_config.json`, and on Linux at `~/.config/Claude/claude_desktop_config.json`. With VS Code installed, the commands are:

   ```bash
   # macOS
   code ~/Library/Application\ Support/Claude/claude_desktop_config.json
   # Linux
   code ~/.config/Claude/claude_desktop_config.json
   ```

   Windows keeps the same file at `$env:AppData\Claude\claude_desktop_config.json` (PowerShell notation).

3. **Add the server.** macOS and Linux share the same JSON:

   ```json
   {
     "mcpServers": {
       "weather": {
         "command": "dotnet",
         "args": ["run", "--project", "/ABSOLUTE/PATH/TO/PROJECT", "--no-build"]
       }
     }
   }
   ```

   Replace `/ABSOLUTE/PATH/TO/PROJECT` with the absolute path to your weather project. Keep the four arguments in this order: `run`, `--project`, the path, and `--no-build`.

4. **Save and restart.** Write the file to disk, then restart Claude for Desktop. The restart is part of the procedure each time you add a server to the file.